A perfect record means less when the problems were chosen for it. In one Anthropic cost measurement for the Claude Platform, all 50 delegated runs (5 per problem) were correct because being correct in all 5 was a condition for keeping a problem, along with Claude Fable 5 alone being right in both archived runs. Ten problems from a 26-problem slice qualified. The delegated configuration was not re-run; Fable 5 alone was, and it finished right in 68 of 70 runs. This is the BrowseComp comparison of Fable 5 alone with a Fable 5 orchestrator delegating to one Claude Sonnet 5 worker.